# How SCIM Provisioning Works in Claude Enterprise

SCIM provisioning, available on the Claude Enterprise plan, keeps an organization's membership and groups matched to its identity provider (IdP). The IdP connects to the organization through the WorkOS integration, and two kinds of data travel over that connection: the members in the SCIM directory, and the SCIM groups that have been pushed from the IdP to WorkOS.

## Automatic sync

Routine changes need no action from an admin. Whenever the IdP pushes an add, a removal or an edit of a member or group to WorkOS, the Enterprise organization receives it automatically. The organization polls WorkOS for update events every minute and works through them in a queue. This method is eventually consistent, which means the organization catches up with the IdP after a delay. Syncs typically complete within minutes, but they can take several hours during periods of high system traffic.

## Two records, two kinds of sync

An admin who runs a sync by hand chooses members, groups or both, and each choice refreshes a different record.

A **member sync** updates the record of which members are mapped to seats, seat tiers and seat roles. The seat roles are Custom, User, Admin and Owner. A member sync can affect whether members are able to log in to Claude.

A **group sync** updates the record of which SCIM groups exist and who belongs to each one. Group membership determines two things: the capabilities that members with custom roles can use, and group spend limits.